On a fact-checking tool for a newsroom, Claude sometimes halts in the middle of a long series of web searches. The developer's workaround strips out the search call that has no result yet and adds a user message saying "please continue."

The Claude Messages API defines a different continuation for this case, which it signals with `stop_reason: "pause_turn"`. That value means the loop that runs server tools, such as web search, reached its iteration limit. Without Resumable Messages (beta), the follow-up request is built in two steps:

1. Keep the earlier messages and append the response's `content`, unchanged, as an `assistant` message. Any `server_tool_use` block that lacks a result block stays in.
2. Send the request with the same `tools` as before, and put no user message after that `assistant` message.

Both parts of the workaround should go: the pending search call is kept, and the "please continue" message is dropped.